**Q: I'm new to the legal-clinic plugin. Is `/legal-clinic:build-guide` the command for setting my clinic's jurisdiction and supervision style, or is that somewhere else?**

That happens elsewhere. In Anthropic's claude-for-legal repository, `/legal-clinic:build-guide` does not configure the legal-clinic plugin globally, because each guide it writes covers a single practice area. Plugin-wide configuration, meaning supervision style, jurisdiction and practice areas, is done with a different command:

```
/legal-clinic:cold-start-interview
```

The `build-guide` skill has a second limit as well: it does not author student work product. The guide it writes is configuration meant for the supervising attorney, and it is not a draft for a client.